**Finding the failed requests in a finished batch**

Failures in a Message Batch on the Claude API don't vanish, because each request gets a result whether it worked or not. A request that ran into an error is marked `errored`. One that Claude hadn't received when the 24 hours ran out is `expired`, and one that Claude hadn't received when you canceled the batch is `canceled`. None of those three is billed. A request that Claude replied to is `succeeded`, which includes refusals from Claude Opus 5.5. To find the failures, read each result's `type`.